The **Default model** card, the repository card and the access bundle card are the extra controls that a Claude Tag channel manager gets on a Slack channel's Configure page. **Default model** sits on the **General** tab, while the repository and access bundle cards sit on the **Tools and access** tab. They show up for a manager in a channel assigned to that manager, and members without the role don't see them. Channel managers, available on the Enterprise plan, are organization members who set up Claude in specific channels without the Owner role.